**Four Middle-Office Use Cases Compared**

Anthropic's guide "The AI Investment Firm" lists four main use cases for Claude and AI agents in middle-office operations. They differ in what they take in and what they produce. A break, in this context, is an item that does not match during reconciliation, and a confirm is a trade confirmation.

| Use case | What it works from | What happens |
|---|---|---|
| Reconciling positions and investigating breaks | Files from prime brokers, administrators, exchanges and custodians, or on-chain balances | A scheduled agent pulls the files, and code matches positions, trades and cash. |
| Handing shared-inbox triage to an agent | The operations team's shared mailboxes | An agent sorts and routes incoming requests, answers routine internal ones from systems of record, and escalates anything near its deadline. |
| Checking reports, notices and confirms against the firm's records | Notices, confirms and portfolio-company reporting packs, among other documents | Claude turns them into structured terms, checks them against the firm's records, and flags mismatches. |
| Briefing the team before market open | Overnight breaks, fails, margin calls and escalations | Claude drafts a one-page brief that also gives the follow-up for each break. |

The triggers differ as well. Reconciliation runs on a schedule, inbox triage follows requests as they come in to the mailboxes the agent watches, and the brief is drafted by the time the desk arrives.

Two of the use cases hand specific items back to people. In the guide's account, requests close to their deadline go to the operations team as escalations, and mismatches found in notices, confirms and reporting packs are flagged for the same team.